When `claude --plugin-dir ./any-mod` exits with a message that starts `--plugin-dir is disabled by your organization's managed settings`, an administrator has turned off loading through startup flags in Claude Code. The same policy turns away `--plugin-url`, `--agents`, and `--mcp-config`, and it prevents a mod written by Claude mid-session from loading (mods are plugins whose code runs inside Claude Code). The setting behind all of this, named in parentheses in that message, is `disableSideloadFlags`.